**Which context should the Go goroutine use?**

*Go service, Claude Managed Agents self-hosted sandbox. A webhook arrives and I need to process the queued work. What does the processing code look like, and what context does it hang off?*

Start a goroutine off `context.Background()` and let the HTTP handler acknowledge the delivery, because a session run outlives the webhook delivery timeout. The Go SDK offers no `RunOne` convenience, so claiming and servicing are separate steps. Inside the goroutine, loop over `poller.Next()` on a poller built with `environments.NewWorkPoller`, and make this call for each item:

```go
worker.HandleItem(ctx, environments.HandleItemOptions{
	WorkID:         item.ID,
	EnvironmentID:  item.EnvironmentID,
	SessionID:      item.Data.ID,
	EnvironmentKey: environmentKey,
	WorkSecret:     item.Secret,
})
```

The process must stay alive until the loop ends. Omitting `WorkSecret` makes sessions with memory stores fail at claim time.